**Q: I want Claude Code to use only the skills my team wrote, not the ones that ship with it. How do I do that without losing ours?**

Set the Boolean `disableBundledSkills` to `true` in any settings file. It is unset by default, so the bundled skills load.

```json
{
  "disableBundledSkills": true
}
```

With this in place, Claude Code removes its bundled skills and bundled workflows. Built-in commands such as `/init` are hidden from the model, but you can still type them yourself. Your own material is safe: skills in `.claude/skills/`, anything in `.claude/commands/`, and skills from installed plugins are unaffected. That last point also means that plugin skills written by other people keep loading.